**Finding, sending and restricting: which name does what**

To reach another Claude Code session, Claude first discovers it and then sends the text, using the `ListAgents` and `SendMessage` tools. An administrator who wants to remove both tools and refuse incoming messages for an organization can do so in managed settings:

```json
{
  "permissions": {
    "deny": ["SendMessage", "ListAgents"]
  },
  "crossSessionInbound": "refuse"
}
```

Denying `SendMessage` also removes messaging to subagents and agent-team teammates. Approval for messages that leave the machine is controlled by `isolatePeerMachines`. Along with `crossSessionInbound` and `dialogExpiry`, it is one of the three settings related to cross-session messaging.